**Q: Our org issues short-lived tokens rather than long-lived API keys. Can a Claude apps gateway Anthropic upstream use one, and how does it differ from `api_key`?**

Yes, set `oauth_token` in the `auth` block of the `provider: anthropic` upstream. The two credential forms differ in the header they send: `api_key` sends `x-api-key`, and `oauth_token` sends `Authorization: Bearer`. The bearer form is the one meant for orgs like yours.

```yaml
upstreams:
  - provider: anthropic
    auth:
      oauth_token: ${file:/var/run/secrets/anthropic-oauth-token}
```

Watch the refresh behavior. The gateway reads this bearer once at startup, so refreshing it means remounting the secret and restarting. If you want automatic refresh, Workload Identity Federation provides it on the same upstream type.